**My days at the bench are chopped up by timers and incubations. Would Claude Academy's AI Fluency for Scientists mean sitting through long lectures?**

It wouldn't. A single lesson in AI Fluency for Scientists (beta) runs between 2 and 7 minutes, so one can fit into a short wait between steps of a protocol. The format is also mostly active: the majority of the lessons are hands-on exercises that you carry out in Claude. There are 40 of these short lessons in the course, and together they add up to about 3 hours.